A missing export does not stop the overnight production report in Claude for Manufacturing, and it must not appear as a zero. The run goes ahead, the day record is set to `data_complete: false`, and the gap is displayed at the top of the page and again in the trend. Since nobody is present at 4am to answer, the run asks nothing. These instructions to Claude belong to the `morning-plant-pulse` skill.